# How to combine every managed settings source in Claude Code

Managed settings are the Claude Code settings an organization deploys to developers' machines. They can arrive from several admin sources, such as server-managed settings from claude.ai, an MDM policy, or a `managed-settings.json` file. By default Claude Code reads most keys only from the one source it selects. These steps make it apply all of them, on Claude Code v2.1.242 or later.

**1. Check who can edit policy on the machines.** With merging on, list entries from a lower-ranked source, including `permissions.allow` rules and hooks, join the policy. Proceed only if developers cannot create or edit an MDM policy or managed settings file. Local administrators are the main risk, because someone with admin rights on a machine can change the managed source directly. That risk is the reason MDM tooling can push the profile or file again on a schedule, and the reason the HKLM registry and the macOS managed preferences domain exist.

**2. Set the key in the highest-ranked source you deploy.**

```json
{
  "managedSourcesBehavior": "merge"
}
```

**3. Cover machines outside server-managed settings.** A machine that doesn't receive server-managed settings needs the same key in its MDM profile.

**4. Verify on one machine.** Open the Claude Code CLI in a terminal, run `/status`, and find the `Setting sources` line. It names the sources that combined. After `Enterprise managed settings`, a merged policy shows a list ending in `, merged`, for example `(remote + file, merged)`. Use the terminal for this check, since the same command in the Claude Desktop Code tab opens a card without that line.